**`UpdateSession`: just edits to the session object, or more than that? (Claude Platform on AWS)**

Considerably more. This IAM action authorizes six routes:

```text
POST   /v1/sessions/{id}
POST   /v1/sessions/{id}/events
POST   /v1/sessions/{id}/resources
POST   /v1/sessions/{id}/resources/{id}
DELETE /v1/sessions/{id}/resources/{id}
POST   /v1/sessions/{id}/threads/{id}/archive
```

Any write to an existing session's events, resources or threads falls under it. Verb-based wildcards therefore miss these operations: a deny on `aws-external-anthropic:Create*`, `Delete*` or `Archive*` leaves a principal able to send events, add or delete session resources, and archive session threads. Those routes close only when `UpdateSession` itself is denied.